**Briefing: the statistical-analysis skill in Anthropic's Data Analyst plugin**

*What it is.* The statistical-analysis skill is one of the skills in the Data Analyst plugin, kept in Anthropic's knowledge-work-plugins repository on GitHub. The plugin is designed primarily for Cowork, Anthropic's agentic desktop application, and also works in Claude Code. It is installed with two commands:

```
claude plugin marketplace add anthropics/knowledge-work-plugins
claude plugin install data@knowledge-work-plugins
```

The skill's front matter sets `user-invocable: false`.

*What it covers.* Five subjects make up the skill: descriptive statistics, trend analysis, outlier detection, hypothesis testing, and guidance on when to be cautious about statistical claims.

*When it applies.* According to its description, the skill is for analyzing distributions, testing for significance, detecting anomalies, computing correlations, or interpreting statistical results.

*A standing rule for summaries.* For business metrics, Claude is told to always report the mean and the median together. A significant divergence between the two means the data is skewed, and in that case the mean by itself misleads.

*A standing rule for forecasts.* Claude is also told to always communicate uncertainty by giving a range and not a point estimate. The skill's acceptable example reads "We expect 10K-12K signups next month based on the 3-month trend", and its unacceptable one reads "We will get exactly 11,234 signups next month".

*Where it hands off.* The skill says to escalate a forecast to a data scientist when trends are non-linear, when there are multiple seasonalities, when external factors such as marketing spend or holidays are involved, or when the accuracy of the forecast matters for resource allocation.